Organizations that send outbound traffic through their own proxy can still have Claude Enterprise's HIPAA configuration apply to Claude Code. The condition is reachability: the corporate HTTPS proxy has to be able to reach every host that Claude Code requires, `api.anthropic.com` among them. Some proxies also inspect TLS traffic, in which case the proxy's certificate needs to be trusted. The way to trust it in Claude Code is custom CA certificates.